`design_project_created` (object `DesignProjectCreated`) is the Claude Compliance API activity that records the creation of a Claude Design project. It appears in the results of `GET /v1/compliance/activities`. The new project is identified by `design_project_id`, for example "design_proj_01HX...". The `creation_method` string says how it was made and takes one of four values: "direct", "duplicate", "remix", or "template_from_project". An optional `project_type` gives "project", "template", or "design_system".